**"Be more specific" is hard to act on**

Tomasz, a freelance developer, is adding class-cancellation alerts to a gym's app with Claude Platform. His prompt is a single line plus the class data, and his client keeps telling him to "make it clearer" without saying how.

A clear and direct prompt for Claude supplies three things: context, the output format wanted, and constraints. Each one answers a question that a new colleague would raise before starting the task.

- **Context** answers "What is this for, where does it go, and who reads it?"
- **Output format** answers "What should the reply look like?"
- **Constraints** answer "What must it stick to or leave out?"

Tomasz can write one paragraph for each part: gym members read the alert as a push notification, it must be brief plain text, and it must not suggest replacement workouts.